`claude --debug` and `jq` are two tools that Anthropic's plugin-dev hook-development skill recommends for checking Claude Code hooks. Running `claude --debug` produces detailed logs for testing. `jq` validates the JSON that a hook outputs, as in this example from the skill:

```bash
output=$(./your-hook.sh < test-input.json)
echo "$output" | jq .
```